**Q: My plan is to set `disableAllHooks` to kill users' Claude Code mods and keep our managed `PreToolUse` hook as the safety net. Sound good?**

That won't work, because `disableAllHooks` takes your hook down too. It's the widest mod control. Set to `true` in managed settings, it stops the mods in every installed plugin, your organization's included, and turns off every hook in settings files. Your managed `PreToolUse` hook would no longer block anything, and custom status lines and `/goal` stop working as well. Mods built into Claude Code aren't affected.

To refuse users' mods while leaving settings hooks running, use `allowManagedModsOnly`, an option on Claude Code's built-in guard, instead.